A startup developer has two jobs for Claude Code this week: tidying one short file, and auditing a large set of documents where every finding must be rechecked. He pays the API bill and wants to know how much machinery each job deserves.

The choice is between a single agent, subagents, and a dynamic workflow, in which Claude writes a script that coordinates many subagents from code (CLI v2.1.154 or later). A workflow is worth it in three cases:

- The task outgrows one context window.
- Verification has to be enforced by structure.
- The orchestration itself is worth keeping.

The document audit meets the first two conditions, so a workflow fits. The short file meets none of them. The cost of a workflow is tokens: its many subagents use substantially more than a single-agent session would.